**Agent activity with no sandbox running**

With sandboxes held back after a database restore, a self-hosted Claude Managed Agents server can still see agent activity. Turns that never finished may pick up again as soon as the servers start, making model and MCP calls before an administrator has re-paused anything. If that short window is unacceptable for some secret the agent holds, close it in advance: go to the issuing service and revoke the vault credential there before restoring the backup.